**`result.content.type` after an MCP sampling request (Python)**

`result.content.type` gives the content type of the result that `ctx.session.create_message` returns in a Python Model Context Protocol (MCP) server. That call requests sampling, in which the connected client calls Claude for the server. The example tool below checks the type before using the result. It returns `result.content.text` when the type is `"text"` and raises a `ValueError` in any other case:

```python
result = await ctx.session.create_message(
    messages=[
        SamplingMessage(
            role="user",
            content=TextContent(type="text", text=prompt)
        )
    ],
    max_tokens=4000,
    system_prompt="You are a helpful research assistant",
)

if result.content.type == "text":
    return result.content.text
else:
    raise ValueError("Sampling failed")
```